**Q: My PDF runs to well over a hundred pages. Doesn't `/pdf-viewer:annotate` have Claude read the whole thing before it suggests any markup?**

No. The Understand step of `/pdf-viewer:annotate`, from the PDF Viewer plugin in Anthropic's anthropics/knowledge-work-plugins repository, covers only the first page range, and that range is at most 20 pages. Claude is told to read the content by calling the `interact` tool with the `get_text` command on those pages, which the command's instructions write as `interact` → `get_text`. Understand is the second step of the default workflow. It comes after the PDF is opened and before Claude proposes annotations, and the command then works through the document section by section.